For a one-off job, a contractor on a film festival's scheduling site has been handed the festival's Claude key. Her own key is exported in her shell. Her workaround is to overwrite the variable, run one command, and then restore her key, which she sometimes forgets to do.

The `ant` CLI, Claude Platform's command-line tool, can override the API key for a single run. She passes `--api-key-stdin` and pipes the other key to the command:

```bash
cat festival-key.txt | ant models list --api-key-stdin
```

That run uses the piped key in place of the one in `ANTHROPIC_API_KEY`. Because the override covers only one run, her shell startup file and her exported variable stay as they are, and her next `ant` command goes back to her usual key.